**A generated rules file that gets rejected**

Marcus wrote a script that turns his monorepo's folder list into review rules, one rule for each folder. After the 600th folder was added, the generated file stopped being accepted.

Claude Approvals refuses a policy file (`.claude/approvals.yml`) that exceeds any of its limits, and a file may hold at most 512 rules. His script should check these size limits:

| What | Limit |
| :- | :- |
| One policy file | 448 KiB |
| Rules in a file | 512 |
| Locals in a file | 512 |
| Patterns in a rule, not counting `"!"` items | 256 |
| Overrides | 16 in a rule, 128 in a file |
| Entries in any list | 1,024 |
| `purpose` | 1,000 characters |
| A condition | 4,096 characters, eight levels of parentheses |

Marcus can group folders with the same needs under one rule's `paths`, keeping to 256 patterns.